Luis runs IT for a hotel group. He is happy for front-desk staff to install Claude-built checklists as apps with alerts, but he doesn't want any of them running programs on the shared reception computers.

Device policy (MDM) keys for Claude Desktop handle this in the beta for installing artifacts as apps. There are three separate keys: one turns off installed apps, one turns off app permissions together with full access, and one turns off full access alone. Luis picks the third and sets it to false on macOS or DWORD 0 on Windows.

The keys can only turn features off, so they can't enable something the organization's settings have disabled. Turning a key off takes up to about five minutes. If Luis reverses the decision later, turning it back on needs a restart of Claude Desktop. The keys need version 6.6395.1 or later on macOS and 6.6395.0 or later on Windows.